**Exempting a path from the read block**

With `blockReadsOutsideWorkingDirectories` in use, an app may want a certain path let through while keeping it out of the working directories. Version 0.3.316 of the Claude Agent SDK for TypeScript added a `Settings` field for this. The value must come from `--settings` or from host-sent settings, since it is read from nowhere else. The field is `permissions.blockReadsExemptPaths`.